**Does memory-only holding count as zero data retention?**

Data that never reaches durable storage and is gone within 1 hour of its last use might look like a match for zero data retention (ZDR). On Claude Platform, one feature behaves exactly this way and is still marked as not ZDR eligible: message threads. This beta feature lets the Claude API remember a conversation from one Messages API request to the next. The in-memory handling and the 1-hour ceiling describe how long and where the contents exist, while eligibility is a separate status that threads do not have.